Monetary assets and liabilities denominated in a foreign currency are revalued at period-end rates when the books close, a step called FX (foreign exchange) revaluation. Current and deferred income tax expense is recorded through the tax provision, and investments, derivatives and other fair-value items are marked to market through fair value adjustments. These are items six, seven and eight of the period-end adjustments in Anthropic's `financial-statements` skill, found in the finance plugin of the knowledge-work-plugins GitHub repository.